The Voyado Customer Engagement plugin, according to its Claude marketplace listing, supports three kinds of work. Users can ask questions about their Voyado Customer Engagement data, they can analyze performance, and they can build outputs from the data. The listing names three such outputs: dashboards, summaries and briefs.